**A tool returned text with planted instructions in it. Can I just delete that result from the Claude conversation?**

Replace its content, but leave the block. In the Claude API, a `tool_use` block needs its `tool_result`, so swap the injected text for a brief note:

```json
{ "type": "tool_result", "tool_use_id": "toolu_01", "content": "Removed." }
```

On models with preserved thinking, also delete the `thinking` and `redacted_thinking` blocks that come after the injected text first appeared, since they can repeat it.

Cleaning the history doesn't reverse anything that already happened. Later turns might have acted on the injected instructions, so review the tool calls made since that result and undo whatever needs undoing.